To save time, a developer on a car-rental fleet agent wrote a find-and-replace that turns `cma-server` into `cma-onprem` in every command she copies. It worked until she looked up the Secret with the server API key and encryption key.

Her self-hosted Claude Managed Agents deployment on Kubernetes was first installed at 0.15.0 or earlier and sets `earlierNames: true` in the server values file, so commands need the earlier object names:

| Documented name | Earlier name |
| --- | --- |
| `cma-server` (Deployment and Service) | `cma-onprem` |
| `cma-server-migrate` (migration Job) | `cma-onprem-migrate` |
| `cma-server-environment-<name>` (each environment's Job) | `cma-onprem-environment-<name>` |
| `cma-server-db` (database password Secret) | `cma-onprem-db` |
| `cma-server-upstream` (inference provider credential Secret) | `cma-onprem-upstream` |
| `cma-server-keys` (API key and encryption key Secret) | `cma-onprem-server` |

The last row breaks the prefix swap. Her replacement is also wrong for the `cma-server` namespace and the `cma-server-image` image, which the setting doesn't affect.